The Zoom Rooms API inventory in the partner-built Zoom plugin (`rooms.md`, anthropics/knowledge-work-plugins) covers 121 endpoint operations, 70 path templates and 10 tags, a tag being the heading under which operations are grouped. From largest to smallest, the tags are Workspaces (33), Zoom Rooms Content (31), Zoom Rooms (20), Zoom Rooms Location (10), Zoom Rooms Calendar (7), Zoom Rooms Tags (7), Visitor Management (6), Zoom Rooms Account (4), Zoom Rooms Devices (2) and Room Apps (1).